A support team that wants Claude to act as a co-pilot across its ticket work can find a plugin for that purpose in the Claude marketplace. The tasks covered are ticket triage, customer context research, response drafting, issue escalation and knowledge base building, where issues that have been resolved become self-service content. The plugin that does these things is named Customer Support.